Dispatchers at a moving company will ask an assistant which trucks are free on Saturday. The truck-scheduling tool server is already declared on the agent and its login is already stored on Claude Platform, but the developer can't tell how a run gets hold of that login.

The link is `vault_ids`, a field in the request body of `POST https://api.anthropic.com/v1/sessions` in Claude Managed Agents. A vault holds credentials, and the one attached here holds those for the URL of the MCP server that the session's agent declared. The field is an array, so even a single ID such as `"vlt_abc123"` goes in brackets.

```bash
curl -X POST https://api.anthropic.com/v1/sessions \
  -H "Content-Type: application/json" \
  -H "x-api-key: $ANTHROPIC_API_KEY" \
  -H "anthropic-version: 2026-10-21" \
  -H "anthropic-beta: managed-agents-2026-04-01" \
  -d '{
    "agent": "agent_abc123",
    "environment_id": "env_abc123",
    "async_tools": { "type": "enabled" },
    "vault_ids": ["vlt_abc123"]
  }'
```

This cURL call starts the dispatcher's session and includes the Managed Agents beta header.